`chatSessionRetentionDays` and `taskSessionRetentionDays` set how many idle days Claude Desktop on third-party (3P) waits before it automatically deletes chats and tasks. For a project in version 20.10192.0 or later, the app waits until nobody has used the project for the period, then deletes the chats and tasks and keeps the project. Each key applies on its own: the chat key covers the project's chats and the task key covers its tasks, so chats can disappear first. Versions before 20.10192.0 judge every chat and task by its own idle time, even in a project that is in use.